**Once a pull request is merged, I have to clear its session out of the Claude Code desktop sidebar myself, right?**

No, the app handles that. In the Claude Code desktop app as redesigned in April 2026, a session archives itself when its pull request (PR) merges or closes. Either outcome triggers the archiving, so a PR closed without merging has the same effect as a merged one. Anthropic's reason for the behavior is to keep the sidebar, the list of active and recent sessions, focused on work that is still live.